An ad operations lead at a sports media network keeps her team's ad rules in one JSON file. When the policy team sends a new sentence, someone edits that file directly, and a week later nobody can say which rules produced an old rejection.

The Claude Cookbook guide "Content policy enforcement with Claude" (published August 13, 2026) shows a Python pipeline in which Claude compiles written policy into a ruleset, a JSON document of rules run by an engine that never calls a model. Rulesets there are versioned artifacts. When `compile_single_rule` turns a plain-English sentence into rules, those rules are appended as a new version of the ruleset. The existing ruleset is never edited in place.

In the notebook, the ruleset `active` stays untouched and the additions go into `active_v2`, which has 24 rules. The guide's data is synthetic, and its rules are not compliance guidance.